One hop or two: short-lived credentials can reach a model gateway either way from a self-hosted Claude Managed Agents server. In the one-hop path, the server asks an HTTP callback for a signed assertion and passes the callback's result to the gateway. In the two-hop path, it first trades that assertion for a token at an OAuth endpoint, `inference.credentials.exchange.token_url`. Whether you configure the `inference.credentials.exchange` group decides the path. Both start from `inference.credentials.supplier: oauth_exchange` and need two settings, `inference.credentials.assertion.url` (`CMA_INFERENCE__CREDENTIALS__ASSERTION__URL`) for the callback's address and `inference.credentials.assertion.auth.type` for authenticating to it.